A learner who prefers interactive practice with prompting Claude, and who wants something lighter than Anthropic's prompt engineering tutorial on GitHub, can work in a spreadsheet instead. A lighter-weight version of the tutorial exists in that interactive format. It is known as the Google Sheets prompting tutorial.